**Q: I have an API key for a database, but the site doesn't show up under Credentials in Claude Science. How do I get it on the list?**

A site appears in **Settings > Capabilities > Credentials** through a plugin that covers it. For Claude Science (beta), try these:

1. Add the plugin that covers the site, or turn it on.
2. Allow the site if it's waiting for approval after a plugin update.
3. Remove the site from your allowed websites.

On Team and Enterprise plans, an Owner allows the site and removes it from the allowed websites.

If no plugin lists the site at all, you can't save an API key for it. Some services let you sign in through a connector instead, so check whether yours does.